`usage.output_tokens_details.thinking_tokens` is a field in the Claude Messages API response that reports how many tokens the model used for thinking. It is useful with extended thinking, the deprecated mode in which `budget_tokens` sets a thinking target on models such as Claude Haiku 4.5. Since the model can stop well short of that target, the field shows actual use and informs the next budget adjustment.